A script running in a cloud session can write intermediate files that Claude never hands to the user. When a claude.ai chat in a Claude Enterprise organization continues in such a session, these files remain there and can't be downloaded through any Compliance API endpoint. A reviewer looking for them in the Get chat messages response will find them in neither `files` nor `generated_files`.